**After allowing a custom tool, the output is still owed**

You sent `user.tool_confirmation` with `"allow"` for a custom tool call whose `evaluated_permission` was `ask`, and your part isn't finished. In Claude Managed Agents (beta), the confirmation only grants permission. Your code then executes the tool and reports what it produced. That report is a `user.custom_tool_result` event, shown in Python with `output` as the tool's text:

```python
client.beta.sessions.events.send(
    session.id,
    events=[
        {
            "type": "user.custom_tool_result",
            "custom_tool_use_id": event.id,
            "content": [{"type": "text", "text": output}],
        },
    ],
)
```